A junior developer at an auction house inherits a live bidding page built on the Zoom Video SDK. He wants the auctioneer's video to arrive at a chosen sharpness and needs to know what the available levels are called.

The levels are values of the `VideoQuality` enum, listed in the HD Video Resolution guide of the partner-built Zoom plugin in Anthropic's knowledge-work-plugins repository:

| Name | Value |
|---|---|
| `Video_90P` | 0 |
| `Video_180P` | 1 |
| `Video_360P` | 2 |
| `Video_720P` | 3 |
| `Video_1080P` | 4 |

The guide shows two calls for subscribing to a participant at a specific quality:

```javascript
// Attach video at specific quality
await stream.attachVideo(userId, VideoQuality.Video_720P);

// Or with renderVideo
await stream.renderVideo(canvas, userId, 1280, 720, 0, 0, VideoQuality.Video_720P);
```

`attachVideo` takes the user ID and the quality. In the `renderVideo` example, a canvas comes first and the quality comes last. He passes the auctioneer's `userId` to either one.